**Q: I'm new to the Claude Agent SDK and asked for JSON matching a schema. The final message has `subtype` set to `error_max_structured_output_retries`. What is it telling me?**

The result message is the one the SDK sends when the agent finishes, and its `subtype` field describes how the run ended. The value `error_max_structured_output_retries` says that after multiple attempts, no valid structured output remained to hand back to you.

Two situations produce it. In the first, the agent's attempts failed validation against your JSON Schema. In the second, a model fallback retracted an output that had already been completed, and no successful retry followed. Either way you receive an error result instead of structured data. The `errors` list on that same message shows which of the two causes applied.